# Before and after Dec 9, 2026: the Claude mobile access setting compared

Organizations on Claude Team and Enterprise plans have a setting that governs access to the organization from the Claude mobile apps. The Claude changelog announced on Dec 9, 2026 that this setting had been extended. The table separates what changed from what stayed the same.

| Aspect | Before the announcement | As announced on Dec 9, 2026 |
|---|---|---|
| Scope | Access from the Claude mobile apps | The mobile apps, plus claude.ai in phone and tablet browsers, push notifications to the mobile apps, and Claude Duet voice calls |
| Control used | The mobile access setting | The same setting, with no new one added |
| Location | Organization settings > Capabilities > Claude mobile apps | Unchanged |
| People already blocked | Blocked from the Claude mobile apps | Covered for the added areas too, with no action needed |

## An example

Suppose an administrator on an Enterprise plan blocked an employee from the Claude mobile apps some time before the announcement. After the extension, that earlier block also applies to claude.ai in the browser on the employee's phone or tablet, to push notifications to the apps, and to Claude Duet voice calls. The administrator does not have to block the employee a second time or switch anything on.

An administrator who wants to review the setting opens Organization settings, goes to Capabilities, and looks for Claude mobile apps. Current limitations are listed in the Help Center.